A chat loop that saves only the reply text leaves out the summary that the Claude Messages API needs on the next request. With threshold compaction, the beta that summarizes older context at a token threshold, the client has to send that summary back to proceed from the shorter prompt. In the Python SDK, the easy route stores the whole response:

```python
messages.append({"role": "assistant", "content": response.content})
```

The loop then adds the new user turn and calls `client.beta.messages.create` again with `betas=["compact-2026-01-12"]` and `context_management={"edits": [{"type": "compact_20260112"}]}`. What this carries forward is the `compaction` block.